**Q: If Claude asks for two tools in the same turn and I send both answers back at once, how many more API calls should I expect before the user gets a reply?**

It can be just one. When all the `tool_result` blocks (your answers to Claude's tool calls) go back together in one user message, Claude can answer in a single follow-up response on the Claude API.

The Claude Cookbook's weather-and-time example, published March 5, 2025, showed this with `claude-sonnet-5-5`. Claude requested `get_weather` and `get_time` in one turn, the client returned both results in one message, and the next response was the final text: "In San Francisco, CA it's 12:32 PM. The weather is sunny and 72°F." A run that produced the calls one at a time would have needed an extra request/response cycle.